**The `anthropic-beta` header in SDK methods**

`anthropic-beta` values are added at the method level in the Anthropic Python SDK. A method for a beta API adds that API's value by default. The value is joined with the caller's `betas`, and the caller's `extra_headers` override it. Helpers that use a feature behind a beta add the value in the same way, merged with the caller's. The SDK's CLAUDE.md contributor guide sets a limit: don't opt the caller into a beta the call doesn't need, because a beta changes how the API behaves.